A tax-season calendar app is adding a paid feature in which Claude rearranges events in the customer's own desktop calendar and looks up office hours online. The product manager proposes switching it on silently for all subscribers in the next update.

That feature is built on the computer use tool on Claude Platform, which gives Claude screenshots of a desktop plus control of the mouse and keyboard. Developers should inform end users of the relevant risks and obtain their consent before enabling computer use in their own products, so a silent rollout is the wrong order of steps.

Computer use has unique risks that are distinct from those of standard API features, and they are heightened when Claude interacts with the internet, as this feature does. The team should keep the feature off for each customer until that person has been told the risks and has agreed.